**Headers of the Managed Agents Archive Session endpoint**

Archive Session (`POST /v1/sessions/{session_id}/archive`), part of the Managed Agents beta in the Claude API, lists three request headers, and each of them is marked optional:

- `anthropic-version` takes a string.
- `anthropic-beta` takes an array of `AnthropicBeta` values.
- `anthropic-workspace-id` takes a string.

Of the three, `anthropic-beta` is the only one typed as an array.